**How to clear old tool results with the Claude API in Python**

An agent that searches the web or reads files many times fills its context with results that Claude no longer needs after processing them. Tool result clearing, a strategy of the beta context editing feature, is built for these tool-heavy agentic workflows. Its identifier is `clear_tool_uses_20250919`.

1. Call the beta Messages endpoint, `client.beta.messages.create`.
2. Pass `context-management-2025-06-27` in `betas`. This header enables context editing.
3. List the strategy under `edits` in `context_management`.

```python
response = client.beta.messages.create(
    model="claude-opus-5-6",
    max_tokens=4096,
    messages=[{"role": "user", "content": "Search for recent developments in AI"}],
    tools=[{"type": "web_search_20250305", "name": "web_search"}],
    betas=["context-management-2025-06-27"],
    context_management={"edits": [{"type": "clear_tool_uses_20250919"}]},
)
```

Naming only the type, as this Claude Opus 5.6 request does, leaves every other option at its default value.

Clearing starts once the conversation context grows beyond the configured threshold. At that point the API works chronologically, beginning with the oldest tool results. A cleared result does not vanish silently: placeholder text takes its position and tells Claude that the result was removed.

With default settings, the results are the only thing cleared, and the tool calls that produced them remain visible to Claude. To drop the calls as well, meaning the tool use parameters, set the strategy's `clear_tool_inputs` option to `true`.